The no-code automation tool used by a wedding-planning studio has one field for a secret string and no way to compute AWS request signatures. A developer there wants it to draft vendor emails through Claude Platform on AWS, and was about to write a small proxy just to sign requests.

The IAM action `aws-external-anthropic:CallWithBearerToken` removes the need for the proxy. It authorizes a principal (an IAM identity) to authenticate with an API key, also called a bearer token, rather than AWS SigV4 signing. It works at the authentication layer and maps to no route, so granting it alone lets the key holder call nothing. The developer grants it alongside the route-mapped actions the tool needs: `aws-external-anthropic:CreateInference` for `POST /v1/messages`, plus `aws-external-anthropic:CountTokens` if the tool also calls `POST /v1/messages/count_tokens`.